Enterprise Frontier Safeguards (EFS) customer-owned storage, in beta, can use a Google Cloud Storage bucket in your own cloud account as the home for a workspace's Sealed Safety Data. Holding the bucket doesn't make that data readable to your team. Setup proceeds in three parts:

1. Check your Google Cloud organization policies.
2. Create and test the bucket.
3. Use the Cloud Storage bucket in a workspace.